Four new-pod statuses in a stalled Helm rollout of a Claude Enterprise MCP tunnel map to these checks:

- `CreateContainerConfigError`: confirm that `tunnel.connectTokenSecret` names a Secret with a `connect-token` key.
- `Init:0/1`: if the server certificate's Secret or one of its keys is missing, run setup again or create `tunnel-tls` again.
- `Pending`: confirm that the cluster has room for the pod that a rollout adds.
- `Running` and not Ready: check both the tunnel client's connection and whether the tunnel is at capacity.

For a research preview tunnel, they apply on release 3.0.0 or later.